**Claude reaches our billing service fine in #support but not in #finance. Same credential. What did I miss?**

Check where the Bundle is attached. A credential lives in a Claude Tag Bundle, and storing it there doesn't make it usable across Slack. The Bundle must be attached to each Slack channel or workspace where Claude should use its credentials. If it is attached to #support alone and not to #finance or the workspace, attach it where the finance team works as well.

Consider who is in that channel first, because anyone who can work with Claude where the Bundle is attached can have Claude use the credential. The attachment is one of the prerequisites for Bundle credentials in the Claude Tag API, a beta for Claude Enterprise organizations only.